Reusing the request builder from a live trivia game seemed like a shortcut for generating next season's 20,000 questions in the background. That builder sets `stream: true` and the `speed` parameter so that players see Claude's text quickly. In the bulk job, those requests come back with validation errors.

Both settings are unsupported in the Message Batches API, which processes Messages requests asynchronously. Streaming is rejected because batch results come back as a single file, not a stream. The `speed` parameter belongs to Fast mode, which tunes synchronous latency, and that doesn't apply to asynchronous batch processing. Including either one returns a validation error.

The developer should give the builder a batch path that leaves out `stream: true` and `speed`, and then retrieve the results file once processing has ended for all requests.